A credential added through the Claude Tag API (beta, Claude Enterprise organizations only) applies to HTTPS requests on port 443 with any method. The API has no setting to limit HTTP methods, choose another port, or include extra JSON Web Token (JWT) claims. When a credential in a Claude Tag Bundle does have a setting like one of these, the API treats it as read-only and reports `read_only` as `true`.